# Choosing between forceLoginOrgUUID and allowedAdminConsoleOrgUUIDs in Claude Code

An organization that manages Claude Code in the terminal from the Enterprise Admin Console sometimes keeps managed settings on its computers for something that the console can't set. Those managed settings then name the organization, and two settings can do that.

**Do developers need an Anthropic API key?** If they don't, use `forceLoginOrgUUID`. The computer follows your console and refuses other organizations, and Claude Code won't start any session that has `ANTHROPIC_API_KEY`, `ANTHROPIC_AUTH_TOKEN`, or `apiKeyHelper`. If developers depend on one of those three, choose `allowedAdminConsoleOrgUUIDs`.

**Which Claude Code version do the computers run?** `allowedAdminConsoleOrgUUIDs` needs 2.1.336 or later. On anything earlier the setting has no effect, and the computer doesn't follow the console.

**When is the key actually used?** With `allowedAdminConsoleOrgUUIDs`, Claude Code uses the key, token, or helper for a developer who has never signed in or who has run `claude auth logout`. The exception is a computer whose managed settings also contain `enforceAnthropicSignIn`.

**How much does it refuse?** `allowedAdminConsoleOrgUUIDs` makes Claude Code turn down a sign-in to any other organization that's managed in the console. It lets claude.ai logins, Claude Console logins, and API keys through. Plan for one consequence: a developer who isn't signed in to your organization can receive another organization's server-managed settings, meaning the settings that the organization supplies to Claude Code through its login or key. That can happen with a login to a Team or Enterprise organization, or with a login or API key of a Claude Console organization.